Which opt-in value goes on the request that hooks an agent's saved notes up to a run? A developer writing a raw HTTP client for a genealogy research assistant hesitates here, since the request is about memory but is sent to a different part of the API.

Claude Managed Agents (beta) settles it by endpoint. The header `agent-memory-2026-07-22` replaces `managed-agents-2026-04-01` on memory store endpoints. Attaching a memory store to a session, meaning one run of an agent, counts as a session call, so it keeps the general header:

```
anthropic-beta: managed-agents-2026-04-01
```

The genealogy client thus uses both values, each on its own requests. They must not be combined on a memory store request, where sending both returns a 400. With the Anthropic SDK, `client.beta.sessions.*` calls receive `managed-agents-2026-04-01` automatically.